**Is cache diagnostics eligible for zero data retention?**

Its zero data retention (ZDR) eligibility is "qualified", which means eligible with conditions. Cache diagnostics is the Claude API feature that compares consecutive requests to explain prompt cache misses, and that comparison needs something from the earlier request. Your prompts are not stored, and neither are Claude's outputs. What is kept is a fingerprint made of cryptographic hashes and token-count estimates, held briefly so that the next request can be compared against it. In addition, restrictions apply to Covered Models, so check whether the model you use falls into that group.